**Decision guide: who refreshes the token when Google Cloud workloads call the Claude API through WIF?**

With Workload Identity Federation (WIF), a Google Cloud workload presents a Google identity token and receives a short-lived Claude API access token. Google's token is valid for about 1 hour, and the access token's lifetime arrives in `expires_in`, so any long-running process needs renewal.

**Application code with an Anthropic SDK.** Let the SDK run the exchange and refresh loop by setting its identity token option:

| Language | Option |
|---|---|
| Python | `identity_token_provider` |
| TypeScript | `identityTokenProvider` |
| PHP | `identityProvider` |
| C# | `IdentityTokenProvider` |
| Go | `option.WithFederationTokenProvider()` |
| Java | `IdentityTokenConfig` |
| Rust | `.identity_token()` |

Where the option accepts a token provider, supply one that obtains a new identity token from the metadata server. The SDK then calls it again and repeats the exchange before expiry. A Python provider is short, and its last argument is the audience:

```python
import google.auth.transport.requests
import google.oauth2.id_token


def fetch_google_identity_token() -> str:
    request = google.auth.transport.requests.Request()
    return google.oauth2.id_token.fetch_id_token(request, "https://api.anthropic.com")
```

**Shell scripts.** A script that finishes within `expires_in` can exchange once. One that runs longer must refresh on a timer and perform the exchange again itself.

**Requests you send to the metadata server directly.** Add `format=full` so the token contains the `email` claim. Its absence is the most common Google Cloud-side reason that an exchange fails.

Whichever route you take, a rejected exchange can come back as just `401` `authentication_error` with `Authentication failed`. Look up the actual deny reason in the Claude Console at `platform.claude.com/keys/workload-identity?tab=history`.